**I'm matching tool calls on the name `ReadMcpResource` in the TypeScript Agent SDK and never get a hit. What are the real names of the tools for MCP resources?**

Both tool names end in `Tool`, although their input type names drop that suffix. `ListMcpResourcesTool` lists the resources available from connected MCP (Model Context Protocol) servers, and its `server` string is optional. `ReadMcpResourceTool` reads one specific resource from a server, and it requires both `server` and `uri`:

```typescript
// Tool name: ListMcpResourcesTool
type ListMcpResourcesInput = {
  server?: string;
};

// Tool name: ReadMcpResourceTool
type ReadMcpResourceInput = {
  server: string;
  uri: string;
};
```

Change your match to `ReadMcpResourceTool`, and use `ListMcpResourcesTool` if you also want to catch the listing calls.